**Q: I administer Claude Desktop on a 3P deployment. Everyone's OneDrive path is different, so how do I allow a workspace folder without hardcoding each user's path?**

Put a variable in the path. Claude Desktop v1.14271.0 (2026-06-18) added `~` and environment variable expansion to the `allowedWorkspaceFolders` setting on third-party (3P) deployments, so folder paths can vary per user. Examples of variables that expand are `%APPDATA%` and `%OneDriveCommercial%`.

The release made two more changes for folders that an administrator configures. A new per-folder pre-select option in `allowedWorkspaceFolders` lets such a folder appear as a ready chip when users start a new task. The "Create workspace folder?" prompt was also removed for administrator-configured folders.